The `verify` IAM role in Enterprise Frontier Safeguards (beta) customer-owned storage on Amazon S3 works with test objects. Anthropic uses it to write, read, and delete those objects and their versions under `verify/`, and to list object versions there. The role also reads the bucket's configuration, can list `inventory/`, and can read the inventory report manifests under that prefix. Its permissions on the bucket's KMS key are `kms:GenerateDataKey`, `kms:Decrypt`, and `kms:DescribeKey`.